Lena, a marketing analyst at a furniture maker, has a messy list of links to everything her rivals publish and needs a way to organize it. The content gap methodology in the competitive-brief skill, part of Anthropic's marketing plugin in the knowledge-work-plugins repository, uses two tables.

The Content Audit Comparison has one row per topic or theme, records what content each company has, and ends with a "Gap?" column that flags a gap, an opportunity or parity. Its sample rows show the pattern: no content of your own against a whitepaper and a blog post with video reads "Gap for you," while matching case studies read "Parity."

The Content Type Coverage table marks Y or N per company for eight formats: blog posts, case studies, ebooks/whitepapers, webinars, podcast, video content, interactive tools and templates/resources.

The first table sorts Lena's links by subject, and the second by format.